**Incident review (teaching scenario): the Claude batch that reported no failures**

*Summary.* A team answered a backlog of programming questions overnight with a Claude Message Batch on `claude-sonnet-5-5`. Batch processing ran those Messages API requests asynchronously and returned a result for each one. The job's report showed every result as `succeeded`, yet several questions had been refused.

*First cause: the report read only the result type.* When a safety classifier declines a request in a batch, the result type is still `succeeded`. The sign of the refusal is the message's stop reason, `refusal`. A count of result types therefore treats an answered question and a declined question alike.

*Second cause: the team expected automatic rerouting.* Engineers had assumed that the platform would pass a declined request to another model. Batches do not offer server-side fallback. Collecting the refused requests and sending them to a different model is the developer's job, and no step in the pipeline did it.

*Third cause: the prompts were gone.* The job discarded its inputs after submission, on the assumption that the results would echo them. Batch results leave out the original request, so the refused entries could be identified by `custom_id`, the label given to each request, but could not be rebuilt from the results alone.

*Actions.*
1. Inspect the stop reason of every `succeeded` result and report refusals separately.
2. Store each request under its `custom_id` until its result has been handled.
3. Add a step that looks up refused requests by `custom_id` and submits them to another model in a second batch, leaving out reasoning extraction refusals, which need a new prompt.